The promise from `app.sendMessage`, which sends Claude a message from an MCP App, rejects when the MCP Apps SDK stops waiting. By default, that happens after 60 seconds. A rejection at this point doesn't prove that the message was lost, because Claude can still have it afterward. The view (one rendered instance of the app's UI in Claude) therefore shouldn't tell the user that the message wasn't sent. Wording such as "The request couldn't be confirmed." is accurate.